**QuickBooks and Gmail failures in business-pulse, compared**

The business-pulse skill in Anthropic's small-business plugin compiles a "pulse," a briefing for a business owner. Its `gotchas.md` file covers two connected tools that can fail during a run, QuickBooks and Gmail, and prescribes different handling for each.

| | QuickBooks | Gmail |
|---|---|---|
| How it fails, per `gotchas.md` | Empty results, a sync-in-progress state or an auth error, without a hard exception | Auth is intermittently flaky |
| Part of the pulse affected | Cash | Watch List |
| Mistake to avoid | Treating silence as "no data" and skipping Cash without a word | Showing the raw auth error mid-pulse or stopping the output |
| Effect of the mistake | The owner assumes that there is no QuickBooks data and may waste time reconnecting an account that was only in a transient state | The pulse looks broken, and the owner's trust in the skill breaks |
| What Claude is told to do in the body | Keep the Cash header with "n/a — QuickBooks unavailable (sync error or auth required)" | Continue without the Watch List section, all other sections unaffected |
| Appendix note | "Sources unavailable: QuickBooks — returned empty response" | "Gmail — auth error; Watch List unavailable this run" |

The two mistakes point in opposite directions. With QuickBooks the danger is saying nothing, so the Cash header stays visible whenever the response is empty or an error, and the owner can decide whether to reconnect or accept a partial pulse. With Gmail the danger is a raw error in the middle of the briefing, so the Watch List is dropped and the explanation moves to the appendix, which leaves the owner informed without being alarmed. In both cases the pulse is still delivered and the missing data is named.